Engineers on a data-analysis assistant are arguing over whether the most capable Claude tier on their list belongs in an eval-driven hunt for a cheaper configuration. One says it is obviously too pricey and wants it struck off.

The cost-plausibility screen sets the test. A tier moves out of the model × effort grid to the above-grid extension, a reserve probed only under a specific on-fail trigger, when two conditions both hold. First, no projection within the documented error band brings its low-effort cell in under the medium-effort cell of the next tier down. Second, no measured or reported token-economy evidence, such as the tier using fewer tokens per task, suggests it closes that gap in this workload's regime. If either condition is unmet, the team keeps the tier in the grid.